A two-person team runs a recipe-planning app whose meal suggestions come from an older Claude model called through the Claude API. They want to move to a current model, and so far their plan is homemade: switch models on a test branch, click through the app, and write down whatever looks different.

Anthropic publishes migration guides for this job as part of the Claude Platform documentation. A migration guide covers moving to one of the latest Claude models from a previous Claude version, which matches the team's position.

The guides are listed on the "Migration guides" page at https://platform.claude.com/docs/en/about-claude/models/migration-guide. The team picks the model it wants to end up on, such as Claude Sonnet 5.6, and opens the guide named for it. While working, they can check the API overview for detailed specifications and the Claude Platform release notes for API updates.